The live progress pane in the code-modernization plugin for Claude Code gets all of its content from disk. It reads the files that the plugin's commands write under `analysis/<system>/` and `modernized/<system>/`, where `<system>` is the system being modernized, and it reads the legacy code itself. No model guesses any of what it displays. When a fact has not been written to disk, the pane marks it as missing.